**Can Claude find nonprofits by who leads them?**

*I assumed the Candid connector only looks up organizations whose names I already know. I want women-led groups in a particular field. Is that out of reach?*

Name lookup is only one option. With the Candid connector (in beta, on paid Claude plans), Claude can search nonprofits and foundations by any of these:

- name
- mission
- location
- work area
- transparency seal, a level showing how comprehensive an organization's information is
- leadership demographics

The leadership demographics cover women, BIPOC, LGBTQ+, and people with disabilities, so women-led groups are searchable. You can state several criteria in one request, as in "Environmental organizations in California with BIPOC leadership."